**Millentic Interface**

A Millentic Interface is the form that an internal app takes when Claude builds it through the Millentic connector. The user describes what is needed, and Claude builds it, so no development team is required. The Millentic listing in the Claude marketplace offers three examples of such apps: an order follow-up tool, a supplier portal and a stock overview for the warehouse.